**Code review: a version table for tool features in the Anthropic Ruby SDK**

A pull request records which Anthropic Ruby SDK version introduced each feature that the team's agent uses:

```ruby
ADDED_IN = {
  "code_execution_20260120" => "1.49.0",
  "20260318 web fetch"      => "1.49.0",
  "tool_change events"      => "1.60.0",
  "tool_options"            => "1.63.0",
  "browser use toolset"     => "1.63.0",
  "system.message events"   => "1.44.0"
}
```

**Row 1: correct.** Version 1.49.0 (2026-06-18) added the `code_execution_20260120` tool, along with HTTP middleware for the client.

**Row 2: change to 1.51.0.** The 20260318 web fetch tool was added on 2026-06-29.

**Row 3: change to 1.59.0.** Tool addition/removal blocks and `tool_change` events arrived on 2026-07-24. What 1.60.0 (2026-08-06) added was the `mid-conversation-tool-changes-2026-07-01` beta, which deserves a row of its own.

**Row 4: correct.** Version 1.63.0 (2026-08-18) put `tool_options` on `BaseTool`, for options such as `strict` and `cache_control`.

**Row 5: change to 1.64.0.** The computer use and browser use toolsets came a day later, on 2026-08-19, in the release that made the Files and Skills APIs generally available.

**Row 6: change to 1.50.0.** Version 1.44.0 (2026-05-28) added mid-conversation system blocks and `usage.output_tokens_details`, but support for `system.message` streaming events came on 2026-06-24.

After these corrections the highest entry, and so the project's minimum version, is 1.64.0.